**JavaScript has a single number type, so how did the code-migration-kit's toml report suggest telling ints from floats?**

Amendment 4 of the run1-toml difference report, in Anthropic's code-migration-kit-with-claude-code repository, proposed extending the int/float row of rulebook section S2 for the Python-to-TypeScript port of toml 0.10.2's encoder. It would codify `Number.isInteger`, not `isSafeInteger`, as the dispatch that decides whether a value is handled as an int or a float. The amendment also proposed declaring the known accepted losses, namely that integral floats render without `.0`. With that loss declared, the parity harness, which compares the port's behavior with the Python original, would normalize it instead of each translator rediscovering the problem.